The `max` setting sits at the top of Claude Fable 5.2's effort levels, which control how much the model thinks and how many tokens it uses. It exists for measuring the model's ceiling and for the rare task in which neither time nor tokens matter. Among real workloads, open-ended problems are its most reasonable fit, with scientific discovery and mathematics as examples. Expect slow turns at `max`, along with many more tokens than at `xhigh`, the level below it.